When a request that worked on Claude Fable 5.1 came back as a 400 error after a model upgrade, three questions covered the causes announced on November 9, 2026. Was `prefix_mismatch_behavior` left unset on a request that failed the prefix check? That combination was rejected on every account. Did the request include the older `computer_20251124` tool outside Amazon Bedrock? Did an advisor tool setup give the upgraded executor an advisor that was neither of the two new models? Each case produced the error on Claude Fable 5.2 (`claude-fable-5-2`) and Claude Mythos 5.2 (`claude-mythos-5-2`).